**Parentheses or no parentheses on the error type?**

*Maintaining Claude API clients in six languages. Which ones need `()` to read the error type name?*

Only two of them. Java and Go read it with a method call, and the other four read a property:

| SDK | How to read it |
|---|---|
| Java | `.errorType()` |
| Go | `.Type()` |
| Python | `.type` |
| TypeScript | `.type` |
| Ruby | `.type` |
| PHP | `.type` |

Watch the Java name, which differs by more than punctuation: it's `errorType`, not `type`. Go capitalizes its method. Whichever form you use, the result is the Claude API's error type string, for example `"authentication_error"` or `"overloaded_error"`.